Developers are asking a security engineer to let their coding agents run with fewer interruptions, and he wants to know what should be in place first. "The path to an AI-native SDLC", published by Anthropic on December 17, 2026, advises setting limits on what agents can reach before giving them more autonomy.

Claude Code's sandbox is one such limit. It restricts where shell commands can write and which sites they can reach. Anthropic reports that in its internal use the sandbox cut permission prompts by 84%. The company also describes a second measure: its engineers code on remote virtual machines (VMs), where agents can reach only an approved list of destinations. For detailed best practice, the article points to the enterprise guide to securing coding agents. The engineer's order of work is limits first and wider autonomy afterward.